**`ant beta:worker poll --help` shows `--unrestricted-paths`, so surely the SDK has a matching `unrestricted_paths` argument I can use?**

It used to have one, but that option is no longer accepted. In the SDK helpers for self-hosted Claude Managed Agents sandboxes, passing `unrestricted_paths` raises. The CLI is a separate case: `ant beta:worker poll` still lists an `--unrestricted-paths` flag, and `ant beta:worker poll --help` is where it is described.

For SDK code, name the directories that the agent needs. `AgentToolContext` confines `read`, `write`, `edit`, `glob` and `grep` to the working directory plus `allowed_roots` (`allowedRoots` / `AllowedRoots`), so a build cache outside the working directory becomes reachable once you add it to that list. These path rules apply to the file tools only and do not constrain `bash`.